Anthropic says it builds its commercial terms for Claude around a line drawn in two non-appellate rulings. One part concerns who receives the material: work-product protection typically survives sharing with a third party that owes a duty of confidentiality, but sharing with an adversary can waive it, as *Warner v. Gilbarco* stressed. The other concerns the contract: where the provider may not train on, retain, or disclose confidential data beyond what rendering the service requires, parties may upload it under the protective-order language approved in *Morgan v. V2X* (D. Colo.). This reading dates from June 2026 and isn't legal advice.